Fixing one failure and stopping every failure of the same kind are separate jobs, and an 8D (an eight-discipline problem-solving format that many customers contractually require) gives each its own step. Repairing the problem at hand falls to the chosen corrective actions, which address the root cause recorded in D4. Keeping that class of problem from returning falls to a system-level change. In the root-cause-capa skill of the Claude for Manufacturing plugin, the first job is D5 and the second is D7, titled "Prevent recurrence".